**Q: Am I right that `k12-lesson-plan-creation` wants high school science lessons to admit what science doesn't know yet?**

Yes. Making scientific uncertainty explicit is one of the non-negotiables for grades 9–12 science in Anthropic's `k12-lesson-plan-creation` skill. According to the skill, high-quality high school science acknowledges three things: where models break down, where data is limited, and what remains genuinely unknown. The reason it gives is that treating scientific knowledge as settled facts undercuts the epistemic goal of the standards. This rule sits alongside two other non-negotiables for the band, that mathematical models be explanatory and that science–society connections be substantive.